Lena maintains a tutoring platform where teachers add worksheets for Claude to work with. She is writing a small TypeScript admin page that must send a document to Anthropic's API, show what is stored there, and remove outdated ones.

`client.files` in the Anthropic TypeScript SDK has a method for each step. Sending a file is done by `upload` (the name is not `create`), which issues POST /v1/files and returns `FileMetadata`. The overview comes from `list`, a GET on /v1/files that returns a `FileMetadataPageCursor`. Removal is `delete`, which takes the file ID first, sends DELETE /v1/files/{file_id} and returns a `DeletedFile`.

```ts
client.files.upload({ ...params })         // -> FileMetadata
client.files.list({ ...params })           // -> FileMetadataPageCursor
client.files.delete(fileID, { ...params }) // -> DeletedFile
```